Local Coverage Determinations (LCDs) are regional policies by Medicare Administrative Contractors. The Healthcare MCP Tool Reference in Anthropic's Prior Authorization Review Skill lists CMS Coverage MCP connector tools for working with them. `cms_search_lcds` searches LCDs and can be filtered by state or contractor. `cms_lcd_details` gets the full details of an LCD, including policy text, HCPC codes, ICD-10 codes and related documents.